**Q: If I dump a big pile of plant files on Claude for Manufacturing during onboarding, does it read every one cover to cover? And what if it can't tell what something is?**

No, not every one. The bulk document intake step of the plugin's `onboarding` skill follows the rule "Classify first, deep-read second." On the first pass Claude is told to read only a header row or a first page of each file. A file gets read in full only if it routes to one of the setup steps. When a file can't be identified, the skill puts it by name on the gaps list, which is the list of open items handed back at the end of setup, and has Claude ask you about it in one line.